**I've been looking at Anthropic's claude-code-security-review repo and noticed it has an evaluation tool. Am I right that I could point it at some pull request on GitHub to see what the security reviewer would flag?**

Yes, that is its purpose. The SAST (Static Application Security Testing) Evaluation Tool in anthropics/claude-code-security-review runs the Claude Code Security Reviewer on any GitHub pull request so that you can analyze the security findings it produces. The tool's README names three uses: testing the reviewer on specific PRs, evaluating its performance and accuracy, and debugging issues in its security analysis.